**Briefing: How the Cypress Plugin for Claude Handles Questions About Behavior**

**Context.** The Claude marketplace on claude.com lists a plugin called Cypress. According to its listing, it lets Claude create, update and fix Cypress tests, and connect to Cypress Cloud in order to see test results and manage a test suite with that data. Three of its skills bear on understanding how Cypress, a test or an application behaves, and each approaches the matter differently.

**Explanation.** The cypress-explain skill is intended for users who ask how a test works or how Cypress works. It explains E2E (end-to-end) tests and component tests, and it fields questions on the use and behavior of Cypress.

**Documentation.** Official documentation is the territory of cypress-docs. The skill searches for and extracts Cypress information from two named sites, docs.cypress.io and cypress.io. Its description tells Claude to "prefer LLM markdown under /llm/* and refuse unverified API or behavior claims."

**Observation in a session.** To see what happens when a spec runs, cypress-tap drives a Cypress open-mode session by way of `cypress tap`. Its listed abilities are:

- running specs and rerunning them
- waiting until fresh results arrive
- inspecting the reporter and command logs
- querying or rewinding the app under test, with the DOM as one route

**How they differ.** A request to walk through what an existing component test does fits cypress-explain. Checking a statement about a Cypress API against the official documentation fits cypress-docs. Rerunning a spec and reading its command log is work for cypress-tap.